**Q: Weeks down to days, and shelved projects become doable. That's Anthropic's prediction for agentic coding?**

Yes. Anthropic's 2026 Agentic Coding Trends Report predicts that timeline compression, the shortening of development schedules when agents are part of the work, will change project viability. In the report's words, "Development that once took weeks now takes days." Two consequences follow in its account: projects that were previously unviable become feasible, and organizations can respond to market opportunities more quickly. The statement is one of the predictions listed under Trend 6, which deals with how productivity gains reshape the economics of software development.